**I have an afternoon to get a hosted agent prototype running in Ruby. What's the fastest route from an empty folder to Claude Managed Agents code?**

Open Claude Code and run the onboarding subcommand of the `claude-api` skill:

```text
/claude-api managed-agents-onboard
```

The skill interviews you and produces runnable code for your language, and Ruby is among those supported for Claude Managed Agents (beta). Along the way it templates an agent config, configures environments and tools, and sets up the session loop.

It also teaches the concepts you'll need later: how Agent configs differ from Sessions, and the mandatory Agent (once) → Session (every run) flow, where `model`, `system`, and `tools` sit on an agent that you create once and reference by ID.